A payroll library's maintenance bot starts read-only. A maintainer grants edit rights just as Claude asks to run the tests, and the developer wonders where that notice fits without rewriting the top-level system prompt, which could invalidate thinking on models with preserved thinking, such as Claude Opus 5.5.

On a model that accepts system messages, the operator's instruction comes last: assistant turn, tool result, then the `role: "system"` message.

```json
[
  {"role": "assistant", "content": [
    {"type": "thinking", "thinking": "", "signature": "..."},
    {"type": "tool_use", "id": "toolu_01", "name": "run_tests", "input": {"path": "tests/"}}
  ]},
  {"role": "user", "content": [
    {"type": "tool_result", "tool_use_id": "toolu_01", "content": "2 failed, 48 passed"}
  ]},
  {"role": "system", "content": "Plan mode is off. You can edit files."}
]
```

While Claude's turn is last, wait for the user message; breaking the placement rules gets a 400 error from the Claude API. Leave the message in place afterward, and enforce edit rights in the code that runs your tools.